`/author-commerce-evals`, in the commerce-builder Claude Code plugin, opens with Step 0: Claude reads the `## Commerce agent decision record` in the project's `CLAUDE.md`. The record gives the role (both roles mean one dataset per agent), the v1 index (cases cover indexed flows only, plus a refusal case for an unindexed write flow), the renderer modes (`ui` events exist on every surface, so component assertions stand), stubbed methods (their cases carry a skip reason) and absent systems (their rows are replaced). Lacking a record, Claude first obtains the role, the flow set and a source of real ids. A fixture-backed backend counts as a catalog.